A Messages API response made up of nothing but text and tool calls, with no thinking anywhere in the turn, is available from Claude Opus 5 and Claude Haiku 5.5. On those two models the request has to run at `high` effort or below. The setting that produces this result is `thinking.type` with the value `"disabled"`, shown here in a Python SDK call to Claude Haiku 5.5:

```python
response = client.messages.create(
    model="claude-haiku-5-5",
    max_tokens=1024,
    thinking={"type": "disabled"},
    messages=[{"role": "user", "content": prompt}],
)
```